**New ways for customers to send things in**

A chat box, a field for custom instructions, and an API each give your customers another way to reach Claude. Accepting a type of content you didn't take before, links and file uploads for instance, also alters what they can enter. Before making any of these changes, ask again whether customers can instruct Claude in their own words and get whatever they ask for. Claude Platform requires this fresh promptable or non-promptable classification in advance.